The `enabled` setting in a Claude Tag API channel response indicates whether Claude is on, but a value of `false` isn't proof that Claude is off in a Slack channel shared across Enterprise Grid workspaces. Claude can be on there because it is turned on for the same channel under another workspace. One workspace's result therefore doesn't settle the question. Only Claude Enterprise organizations can use the Claude Tag API, which is in beta.